A `fileSuggestion` script for Claude Code, which supplies `@` file path autocomplete, can be a short Bash file. This one reads the JSON from stdin, extracts the `query` field with `jq`, and hands the text to a repository file index. The name `your-repo-file-index` is a placeholder to replace with your own file search command. The script passes on up to 20 lines through `head -20`, and Claude Code shows at most 15 paths.

```bash
#!/bin/bash
query=$(cat | jq -r '.query')
# Replace your-repo-file-index with your own file search command
your-repo-file-index --query "$query" | head -20
```